An orchestrating agent that hands out many pieces of work needs subagents that are both smart and quick. On Claude Fable 5.2, this kind of high-volume workload fits the `low` level of effort, the setting that governs thinking, tool calls, turn time, and tokens. Coding evaluations support the choice: Claude Fable 5.2 beats past models when run at `low`, and Anthropic's testing placed it near what Claude Fable 5.1 scored at higher effort. One caution applies, which is that the model is more likely to stop early on agentic work at lower effort levels.